Someone learning Python in the evenings has finished a small budgeting script and suspects that a function is receiving the wrong kind of value. She works in Claude Code and has a type-checking plugin installed, but she doesn't know what to type to get a check.

Her plugin is Pyright LSP, which brings Microsoft's Pyright static type checker into Claude Code, and she can use it by asking Claude in ordinary language. The Claude marketplace listing offers two sample requests: "check this file for type errors" and "what type issues are in my Python code". The first suits her script. These are given as examples of things to ask Claude in order to use the plugin's type checking. The listing says Claude will draw on Pyright diagnostics to identify type errors.